Project Glasswing is the program through which Anthropic gives a small number of partners initial access to Claude Mythos models. Those partners maintain critical infrastructure or software the world depends on, where a successful attack would be catastrophic. Anthropic said it was working toward steadily expanding access to Claude Mythos 5 through a trusted access program and would share more soon. Claude Security, the open-source reference tools and the practices emerging from Project Glasswing are available to all security teams.